Two founders are sketching an app that summarises job adverts. On Monday they want salary and location, by Wednesday they want skills, and they have not decided which fields the product will keep. They use Claude on Amazon Bedrock and don't want to rewrite a schema for each idea.

The flexible `to_json` schema approach fits this stage. It uses one generic tool that accepts any object, with the wanted fields described in the prompt. It works well for rapid prototyping and experimentation, for simple data extraction tasks, and for situations where data requirements change frequently. The founders' project matches all three, and each new idea is a prompt edit.

If the extraction later becomes critical in production, needs complex nesting or demands the highest possible accuracy, they should move to a dedicated schema.